# Letter to a new teammate: how our C# service sends pictures to Claude

Welcome aboard. Your first ticket touches our image handling, so here is how a picture reaches the Claude API through the Anthropic C# SDK.

A picture travels as an `ImageBlockParam`, one of the content blocks in a user message. Its `Source` property tells the API where the image comes from, and it accepts three types.

When our code has the bytes, as with the warehouse photos saved to disk, use `Base64ImageSource`. You set two properties. `Data` receives the file as a base64 string, and `MediaType` names the format:

```csharp
string shelf = Convert.ToBase64String(File.ReadAllBytes("shelf.png"));
var local = new ImageBlockParam
{
    Source = new Base64ImageSource { Data = shelf, MediaType = MediaType.ImagePng },
};
```

Catalog pictures already have a web address, so they go in as a `UrlImageSource`, with the address in `Url`:

```csharp
var hosted = new ImageBlockParam
{
    Source = new UrlImageSource { Url = "https://example.com/product.jpg" },
};
```

The third type is `FileImageSource`. Choose it for an image that was uploaded to the Files API, because it carries the Files API id of that image.

The program around these blocks is short. It imports the namespaces `Anthropic` and `Anthropic.Models.Messages`, makes a client with `AnthropicClient client = new();`, and awaits `client.Messages.Create`. Our `MessageCreateParams` sets `Model = "claude-opus-5-6"` and `MaxTokens = 1024`, and holds a single `UserMessageParam`. That message lists the image blocks and then a `TextBlockParam` with the prompt, for instance "What is in these images?". Declare that content as `new List<ContentBlockParam> { ... }`, since a bare `[...]` in that position is compiler error CS9174.